**`${CLAUDE_PLUGIN_ROOT}`**

`${CLAUDE_PLUGIN_ROOT}` is an environment variable that Claude Code plugin commands use to build portable paths to files bundled with the plugin. The example commands in the plugin-dev command-development skill, part of Anthropic's claude-plugins-official repository, place it in front of folders such as `scripts/`, `templates/` and `config/`:

```text
${CLAUDE_PLUGIN_ROOT}/scripts/quality-check.js
${CLAUDE_PLUGIN_ROOT}/templates/api-documentation.md
${CLAUDE_PLUGIN_ROOT}/config/lint-rules.json
```

The first of these paths points to a script the command runs, the second to a documentation template, and the third to the plugin's linting rules.